A Claude Code plugin author writing instructions around Model Context Protocol (MCP) tools may need to make one validated call, link several different calls in a chain, repeat one tool over many items, or recover gracefully when a call fails. The tool-usage reference in the plugin-dev toolkit's mcp-integration skill gives a pattern for each of those four needs, for commands and agents alike, and names them simple tool call, sequential tools, batch operations and error handling.